# Four plausible shortcuts that break an upgrade

Each assumption below sounds reasonable to someone upgrading self-hosted Claude Managed Agents, and each is mistaken.

**"We use the new names, so the gateway needs no Service names."** Consider a Kubernetes deployment first installed at 0.15.0 or earlier whose server values file has `earlierNames: false`. All sandbox values files with `egress.mode: gateway` must still name the server's two Services, or `helm upgrade` fails:

```yaml
egress:
  gateway:
    serverService: cma-server
    serverEgressService: cma-server-egress
```

**"The key Secret must be `cma-onprem-keys`."** With `earlierNames: true`, the setting that keeps names from 0.15.0 or earlier, the Secret holding the server API key and encryption key is `cma-onprem-server`. Its standard name is `cma-server-keys`, so swapping the prefix misses it.

**"Last release's sandbox images will do."** On Kubernetes, a custom sandbox image that has fallen out of date can leave sessions short of features or unable to start. Where the Files API copies files in and out of sandboxes, pods can't start at all without the `cma-filesync` image, which is built from the new archive.

**"Copying the directory finishes agent identity."** On Docker Compose, `agent-identity` stores the key that signs agent tokens, and it does need copying to the new Compose directory at each upgrade, with `cp -a` and, if root is the owner, `sudo`. The `volumes:` edit then has to be made again in the new `docker-compose.yml`.